**From a Slack team ID to the Claude Tag workspace fields**

A developer who has worked with Slack's API knows a workspace as a team and holds its team ID. In the beta Claude Tag API for Claude Enterprise organizations, that value counts as Slack's own workspace ID: it begins with `T` (`E` for an Enterprise Grid), shows up at `slack.workspace_id`, and fits the `slack_workspace_id` query parameter. It does not fit `slack_workspace_id` in a request body. There, and in responses, the field holds the workspace's API-issued `id`, whose prefix is `slws_`.